**I'm logging one big transcript file per round with all cases concatenated. Good enough for the hill-climb analyzer?**

Split it up. The hill-climbing layout for a Claude-powered app gives each rep (repetition) of each case its own file, `traces/<id>_rep<k>.json`, inside that round's directory. The file is the verbatim conversation as a JSON list of turns. Each turn has `role` (`system`, `user`, `assistant`, `tool_call` or `tool_result`) and `content`, plus optional `thinking` and `name`.

The analyzer, which reads traces between rounds to propose changes, benefits from this arrangement. It can diff `baseline/traces/case_17_rep0.json` against `v2/traces/case_17_rep0.json` and see exactly which behavior changed for that case and rep.